**Confirming that a parsed Claude summary has the expected key**

Before code relies on a parsed summary, it should confirm that parsing worked and that the needed tag was found. If either condition fails, printing an error and the parsed result shows what did come back:

```python
print("Error: Parsing failed or 'parties involved' section not found.")
print("Parsed result:", parsed_sections)
```

The Python example in the Claude Cookbook summarization guide reaches those two lines only when its guard fails. That guard, applied to the dictionary built from Claude's XML-tagged sublease summary, combines a type test with a key test:

```python
if isinstance(parsed_sections, dict) and "parties involved" in parsed_sections:
```